**Web access for Claude Managed Agents on Amazon Bedrock**

*I'm moving a research agent to Bedrock. It leans on `web_search` and `web_fetch`. Will those come along, and if not, how does it search?*

They won't. Claude Managed Agents is available in beta on Amazon Bedrock, but the built-in web fetch and web search tools are not offered on that platform. For searching, your agent can use AWS's Web Search Tool, which it reaches through Amazon Bedrock AgentCore Gateway. That option addresses web search specifically, so review the parts of your agent that depend on `web_fetch` to pull content from a URL before you migrate.